`data_sources.md` is a reference file of the business-pulse skill, part of Anthropic's Small Business plugin in the GitHub repository anthropics/knowledge-work-plugins. It sits at `small-business/skills/business-pulse/reference/data_sources.md` and gives an exact mapping from each section of the pulse, the report the skill builds, to the MCP (Model Context Protocol) tool that produces it. The file also sets how those tools are called. Its instruction to Claude reads: "Dispatch all calls in a single parallel batch", and it adds that data should not be pulled serially.